Per-user cost results for a Claude Enterprise organization normally include users flagged `deleted: true`. To drop those rows from the legacy `GET /v1/organizations/analytics/user_cost_report`, send `exclude_deleted_users=true`; its default value is false. With the filter on, a page shorter than `limit` does not by itself signal the last page. The reliable signals for continuing are the response's `has_more` and `next_page` fields.